**`processing_status`: from `in_progress` to `ended`**

`processing_status` reports how far a Message Batch has come. A Message Batch is a group of Messages requests that the Claude Message Batches API handles asynchronously. The field holds `in_progress` when the batch is created. It switches to `ended` only after every request in the batch has finished processing, and at that point the results are ready. A batch that someone cancels shows `canceling` right after the cancellation and then also finishes as `ended`.

```json
{
  "id": "msgbatch_01HkcTjaV5uDC8jWR4ZsDV8d",
  "type": "message_batch",
  "processing_status": "in_progress"
}
```